In a parking garage system, a ticket says to show "time remaining," which could mean paid time or time until closing. The developer still wants to hear about any old bugs that the Claude Fable 5.1 coding agent stumbles on, but not to find them silently patched.

The first two sentences of Anthropic's scope instruction for Claude Fable 5.1 handle both concerns:

```text
If, while working or testing, you find a pre-existing bug, a performance concern, or behavior the task doesn't mention, don't fix, optimize or extend it in this change unless the requested behavior cannot work without it; report it as a follow-up in your summary. Where the task is ambiguous, implement the reading its wording and the surrounding code most directly support, state that assumption in your summary, and don't build for the other readings as well.
```

A slow query goes into the summary as a follow-up, unless the new display cannot work without fixing it. For "time remaining," the model is told to build the one best-supported meaning and say which it chose.